**Can my SaaS customers pay Anthropic directly for the Claude calls my product makes for them?**

Yes. Linked billing, a beta feature on the Claude API, is built for this. It lets your customers pay for the Claude usage inside your product through their own Claude organization. Setup on the customer's side happens once: they link their organization to your app. From that point, the payer is a per-request decision that you make. On each Claude API request you choose whether the charge goes to you or to the customer, so the customer doesn't repeat the linking step each time you want them to cover a call.